**What comes back after archiving a thread on Amazon Bedrock**

When a Claude Managed Agents thread is archived on Amazon Bedrock through the beta Archive Session Thread endpoint, the response body describes the thread. It gives identity and lineage (`id`, `session_id`, `parent_thread_id`), timestamps (`created_at`, `updated_at`, `archived_at`), the execution state (`status`), the agent definition (`agent`), and timing and token figures (`stats`, `usage`). The value `type: "session_thread"` marks what kind of object it is. This response type is named `BetaManagedAgentsBedrockSessionThread`.